**`GET /v1/compliance/apps/sessions/local/{local_session_id}/messages`**

This endpoint in Anthropic's Compliance API reads the transcript of one local session. By default the transcript is ordered oldest-first. A local session is a session that a user ran on their own computer in a Claude app while signed in with their organization account, and `local_session_id` identifies which one to read. The operation is titled "Retrieve local session messages".

```
GET /v1/compliance/apps/sessions/local/{local_session_id}/messages
```